A database administrator is paged about slow queries and has already copied some log lines into the Slack thread. Her workspace also gives @Claude access to the monitoring system. She wonders whether her paste still matters, or whether it only delays the live lookup.

In the `claude-tag-oncall` plugin from Anthropic's `anthropics/claude-tag-plugins` repository, both count. The plugin treats data already in hand, meaning the alert's text, pastes and bot posts, as one data signal. Connector access, through connections a workspace admin has set up for Claude, is the other. Its README calls both important. The plugin has Claude read what it holds while pulling the live signal through the connectors it can reach, "not one only after the other". Her log lines are therefore read alongside the live query and don't have to wait behind it.